A public library's developer runs a reading-recommendation service and a bulk job that rewrites old catalog descriptions. Both live in one Claude Console organization linked to the library's Claude Team plan. To keep the bulk job from starving the recommendations, she wrote a script that counts requests and kills the job at an arbitrary number.

The risk she senses is real. With the monthly API credits from a Max, Ultra, or Team plan, all usage of covered products in the linked organization draws from the same balance. That includes the Claude API, Claude Managed Agents, the Claude Agent SDK, and the playground.

Claude Platform's way to cap one project is a workspace spend limit. She gives the catalog job its own workspace in the organization and sets that workspace's spend limit, which caps spending rather than request count.